# How to Have Claude Write the Schema for a Python Tool Function

Every tool function used with the Claude API needs a JSON schema, the document Claude reads to work out when and how to call the tool and which arguments to pass. You do not have to write it from scratch, since Claude can generate it from the function's code.

**1. Copy the function.**

```python
from datetime import datetime

def get_current_datetime(date_format="%Y-%m-%d %H:%M:%S"):
    if not date_format:
        raise ValueError("date_format cannot be empty")
    return datetime.now().strftime(date_format)
```

**2. Give Claude the code and the documentation.** Paste the function into a chat with Claude and include Anthropic's documentation on tool use as context.

**3. Ask for the schema.** A prompt along these lines is suitable:

> Write a valid JSON schema spec for the purposes of tool calling for this function. Follow the best practices listed in the attached documentation.

**4. Copy the result into your code file.** Name the variable after the function and add `_schema`, so that `get_current_datetime` is paired with `get_current_datetime_schema`. The suffix keeps schemas organized and makes each one easy to match with its function.

**5. Optionally wrap it in `ToolParam`.** This type from the Anthropic Python library improves type checking. The tool works without it, but it prevents type errors when the schema is used with Claude's API.

```python
from anthropic.types import ToolParam

get_current_datetime_schema = ToolParam({
    "name": "get_current_datetime",
    "description": "Returns the current date and time formatted according to the specified format",
    "input_schema": {
        "type": "object",
        "properties": {
            "date_format": {
                "type": "string",
                "description": "A string specifying the format of the returned datetime. Uses Python's strftime format codes.",
                "default": "%Y-%m-%d %H:%M:%S"
            }
        },
        "required": []
    }
})
```